**Q: I'm new to this. I'm connecting an MCP server to Claude Code, it asks me to authenticate with OAuth, and the automatic redirect back to localhost never works. Am I stuck?**

You have a fallback if you are on Claude Code 2.1.63 or later. That version added a manual URL paste option during MCP (Model Context Protocol) OAuth authentication. The flow normally finishes through an automatic localhost redirect. If the automatic localhost redirect doesn't work, you can paste the callback URL, the address the flow tried to send you back to, and that completes authentication. The paste step is a fallback for the case where the automatic redirect fails.